**Confirming that an agent wrote its file**

Asking an agent to write a file is followed, in this pipeline, by verifying that the file is on disk. If the interview turn ended without saving the threat model, execution stops with an error telling the user to check the printed trace; otherwise the text is read into `threat_model`. The Claude Cookbook vulnerability detection agent, published April 22, 2026 for the Python Claude Agent SDK, does this by testing `(TARGET_DIR / "THREAT_MODEL.md").exists()`, raising `RuntimeError` when the result is false, and calling `read_text()` on the path when it is true.